**Letting Claude call hosted models without letting it train them**

Diego, a data scientist at an agricultural company, wants to ask Claude in Slack for yield predictions from a model his team serves on Google Cloud. His first idea is to hand over the same ready-made role he uses himself.

With Claude Tag's Google Cloud identity connection, where Claude calls Google APIs using a short-lived token rather than a stored key, that role is too broad if it's **Agent Platform User** (`roles/aiplatform.user`). It includes `aiplatform.customJobs.create` and other permissions that run code. That permission lets Claude run a custom training job even without `iam.serviceAccounts.actAs`, and code running as a service account could obtain a Google credential that works outside Claude.

To let Claude call models, Diego's administrator grants a custom role with `aiplatform.endpoints.predict` instead. The warning applies whether the roles go to the federated identity or to a dedicated service account.